`assist` is one of three values of `pedagogy_posture`, the setting in a supervisor's practice-area guide that the `client-letter` skill checks before handling a routine client letter. The skill belongs to the legal-clinic plugin in Anthropic's anthropics/claude-for-legal repository. Under `assist`, Claude is instructed to produce the letter itself and to flag items for student review. The student then edits the draft and learns by reviewing it.